A front-end developer plans features in the chat panel of the Claude Code extension for VS Code. She sketches a redesign in plan mode, closes the editor, and the next day finds she has to switch the reopened conversation back to plan mode by hand.

In the VS Code extension's chat panel, a conversation that ended in plan mode resumes in plan mode, subject to some exceptions specific to VS Code. This restoration requires Claude Code v2.1.246 or later, so an older version is the first thing for her to rule out. The same minimum version applies to non-interactive resumes with `claude -p --resume` and `claude -p --continue`, which restore plan mode only under further conditions, such as passing `--permission-prompt-tool`. A teammate scripting those commands needs v2.1.246 or later as well.